**Q: I look after our network proxy. Developers say Claude Code's Remote Control now fails with an error behind it, though it worked before. What changed?**

Claude Code 2.1.326 (November 16, 2026) changed how Remote Control connects through a proxy. Its requests started using a CONNECT tunnel, and a proxy that refuses CONNECT stops Remote Control with an error. If your proxy rejects CONNECT requests, that matches the failure your developers report, and the proxy needs to accept CONNECT for Remote Control to work through it. Ask an affected developer to run `claude --version` so you can confirm that their installation includes this change, then check how the proxy handles CONNECT.